Migrating a long-running agent to the model that Anthropic launched on February 5, 2026 means checking two parts of the request. A manual thinking setup, `type: "enabled"` with `budget_tokens`, is deprecated there, and Anthropic recommended switching to adaptive thinking with `thinking: {type: "adaptive"}`. Any prefilled assistant message has to go as well, because prefilling is unsupported. These rules apply to Claude Opus 4.6, which was designed for complex agentic tasks and long-horizon work.